A legal operations manager has just moved the team's escalations to a new channel and wonders where the daily release check learns where to look and where to report. For the launch-watcher agent in Anthropic's claude-for-legal product-legal plugin, the first step of every run is to read this configuration file:

```
~/.claude/plugins/config/claude-for-legal/product-legal/CLAUDE.md
```

Three things come from it: the launch tracker location, the risk calibration table and the escalation channel. The calibration table is built during the plugin's cold-start interview, which reads ten past launch reviews to learn what the company actually blocks and what it waves through. Once the agent has these settings, its second step is to query the tracker, Jira or Linear, for tickets with a target date 30 days out or less.